**Q: I assumed every Skill needs a unique name that I pass in at creation. What happens on the Claude API if I skip it or reuse one?**

Neither is a problem. On `POST /v1/skills`, the Claude API's Create Skill endpoint, `display_name` is an optional parameter that accepts a string or null. It is a human-readable label for the Skill, limited to a single line and a maximum of 255 characters. It is not unique, so two Skills can carry the same label; the unique identifier is the Skill's `id`. If you omit `display_name` at creation, the API derives it from the `name` in the frontmatter of the Skill's SKILL.md file. For that reason, the Skill object always has a `display_name` set.